The owner of a furniture delivery business wants an AI agent to deal with people the way a dispatcher does: confirm times with customers, coordinate with drivers, and see a call through from start to finish. He asks whether phone and text can be a real working channel for an agent.

AgentPhone's listing in the Claude marketplace makes that claim. It says that because AgentPhone is built for two-way conversation, voice and messaging become "a first-class communication and identity channel for agents". According to the listing, this lets agents reach customers, coordinate with people, and run calls end to end. The listing ties this to an agent's ability to read a text thread or handle a live call and answer in context.